`user.custom_tool_result`, together with `user.tool_result` and `user.define_outcome`, is processed by a Claude Managed Agents session on receipt. None of the three passes through the queued phase, the stage in which `processed_at` is `null`. Their echo on the stream arrives with `processed_at` already populated. A pending-to-acknowledged UI built on the idea that the first sighting is always `null` never clears for them, so a populated value on first sighting should count as acknowledged right away.